**So Anthropic's 2026 outlook is basically "the same coding tools, a bit better"?**

No. Anthropic's 2026 Agentic Coding Trends Report predicted the opposite, that the gains in 2026 would extend far beyond incremental improvements to existing tools or models. Two expectations illustrate the scale it had in mind. First, Anthropic expected single agents to become coordinated teams of agents. Second, it said that tasks which took hours or days may now be completed with minimal human intervention. Both are forecasts drawn from what Anthropic was seeing with customers, and the report states that they are not certainties about the future.